**Checking every model name against a Claude Code gateway**

To learn whether a gateway passes a model name through to your provider's API, post a request with `max_tokens` set to 1, once per name Claude Code will ask for, background model included. In PowerShell:

```powershell
Invoke-RestMethod -Method Post -Uri "https://llm-gateway.example.com/v1/messages" `
  -Headers @{ "Authorization" = "Bearer <gateway-key>"; "anthropic-version" = "2023-06-01" } `
  -ContentType "application/json" `
  -Body '{"model": "claude-sonnet-4-6", "max_tokens": 1, "messages": [{"role": "user", "content": "."}]}'
```

Swap in your gateway's URL, a routed model name, and any administrative, test or developer key it accepts. Where no separate admin credential exists, a developer key issued to yourself serves. This check opens the LLM gateway rollout for Claude Code as the step "Confirm the gateway routes your models."